**Which CRMs get a dedicated skill in Windsor.ai for CRM, and do those skills all do the same thing?**

Four CRMs have their own skill in the Windsor.ai for CRM plugin for Claude, and their scope differs. The gohighlevel skill analyzes GoHighLevel CRM data, including contacts, opportunities, pipeline stages, deal value, appointments, campaigns and lead sources. The hubspot skill analyzes HubSpot CRM and marketing data. The pipedrive and salesforce skills go further, since each both analyzes and updates its CRM. All four work through Windsor.ai. Zoho CRM and ActiveCampaign have no platform-specific skill among the plugin's seven.